Sven, who publishes tooling for a robotics club, named a custom agent with a colon between two words and found it rejected. He had also written "yes" for a true-or-false field in a skill header and wasn't sure it would be understood.

Both answers come from Claude Code 2.1.218. Agent markdown files now reject agent names containing `:`, because that character is reserved for plugin namespacing. Sven needs a name without a colon.

His "yes" is fine. The release added `yes`, `no`, `on`, `off`, `1` and `0` as accepted values for booleans in skill and plugin frontmatter, the header fields at the top of the file. They're case-insensitive and work alongside `true` and `false`. So on Claude Code 2.1.218, a skill header can express an off switch as `off`, `no`, `0` or `false`.